**Writing a smoke test in Python for Claude Sonnet 5.6. I want to see why generation ended and print just the readable answer. What should it look like?**

This script, using the Anthropic Python SDK, meets the request rules for Claude Sonnet 5.6:

```python
client = anthropic.Anthropic()

response = client.messages.create(
    model="claude-sonnet-5-6",
    max_tokens=4096,
    messages=[
        {
            "role": "user",
            "content": "Compare queues and direct calls between services",
        }
    ],
    output_config={"effort": "medium"},
)

print(f"Stop reason: {response.stop_reason}")
for block in response.content:
    if block.type == "text":
        print(block.text)
```

No `thinking` field is needed. Omitting it is valid, and the model still runs with thinking, with effort controlling how much. `response.stop_reason` tells you why the response ended. The loop over `response.content` checks `block.type == "text"`, so only text gets printed even when a thinking block comes first.